**The Usage page in the Claude for Government web portal**

Usage is the page in the Claude for Government web portal that reports two things: how much of the user's allowance has been used, and when that allowance resets. If a limit fills, the user's access pauses until the reset. The portal opens in a browser at the agency's Claude for Government address followed by `/gateway`.